An investment analyst, Marco, holds an 800-page internal financial document and asks Claude, "What risk factors does this company have?" without supplying any of the text. No useful answer can come from this, because the document is private and Claude has no idea what is inside it, whether in the Executive Summary or the Risk Factors section.

To get specific answers, Marco must deliver the relevant information to Claude within the prompt. The difficulty is that a prompt can only hold so much text. An application built on the Claude API has two ways to proceed: put the document's entire text into the prompt, or use Retrieval Augmented Generation (RAG), which splits the document into chunks and sends only the ones that matter for the question.